**Setting environment variables for all Claude Code sessions**

Environment variables that should be present in each Claude Code session, and in the subprocesses of that session, can be defined in a settings file. A user file, a project file, a local file, and organization-deployed managed settings are all valid locations for them. The settings key under which these variables are defined is `env`.